An operations manager who looks after her firm's contact database wonders whether an AI tool processing a prospect's statements might quietly add a record or update a field along the way. The prospect-intake skill in Anthropic's Claude for Financial Advisors plugin forbids that. It tells Claude to write to the CRM only after the advisor explicitly says yes, and never to attach, create or modify anything before then. The rule extends to small changes, including editing a field on an existing contact that Claude found while searching for the prospect. The skill's reason is that the prospect isn't yet a client. In practice, Claude shows the advisor one summary of what it is about to attach or create and waits for the go-ahead on that batch. Without the yes, the skill allows no change to the CRM.